**`disable_parallel_tool_use` on the Claude API**

`disable_parallel_tool_use` is the Claude API setting that turns parallel tool use off. Parallel tool use means that Claude can request several tools inside one assistant turn, each as its own `tool_use` content block. The capability is on by default, so a request that never sets `disable_parallel_tool_use` permits multi-tool turns. An application that defines a `get_weather` tool and a `get_time` tool, for example, should expect that one response may contain calls to both.